**Quotes of uneven length in a tooltip**

Henrik designed a one-line hover box for the evidence behind answers in a logistics firm's handbook tool. In testing, some quotes overflow it, because he assumed every quote would be a single sentence.

That assumption does not hold for Claude API citations. Plain text documents are automatically chunked into sentences, and one `char_location` citation, the type returned for plain text, can cover one sentence or several consecutive ones. It will not cite text smaller than a sentence. In the Claude Cookbook's loyalty program example, which uses `claude-sonnet-5-5`, two citations held one sentence each, while another's `cited_text` held two:

"PetWorld offers a loyalty program where customers earn 1 point for every dollar spent. Once you accumulate 100 points, you'll receive a $5 reward that can be used on your next purchase."

Henrik makes the box grow to fit multi-sentence passages.